Agent Skills are reusable resources that live on a filesystem and supply Claude with expertise in a particular domain. That expertise comes in the form of workflows, context and best practices. Once equipped with them, an agent built for general-purpose work becomes a specialist in the domain the Skill covers, and the same Skill can be used again on later tasks.